# Troubleshooting: a Claude Code hook exits 0 but its JSON has no effect

**Symptom.** Your hook prints JSON to control an action and exits 0, yet the action goes ahead, and on an event such as `PreToolUse` you may see a `<hook name> hook failed` notice.

**Expected behavior.** Exit 0 is the right code for structured JSON control. Claude Code applies the printed fields and lets the action proceed unless they block or deny it, apart from hooks that start a background process.

**Cause 1: a parse or validation failure.** JSON that can't be parsed or fails schema validation turns the run into a non-blocking error, on exit 0 and on every other code except 2. The fields aren't applied, and the action continues unless the hook's failure blocks the action. The message under the notice names the problem.

**Cause 2: stdout isn't a single object.** For a hook that isn't async, JSON output means exactly one JSON object, on one line or several, surrounded only by whitespace. Claude Code sorts other stdout as follows:

- Output not enclosed in `{` and `}` is plain text, which includes a JSON array and a quoted JSON string.
- Two or more lines that each parse as JSON, the first opening with `{` and the last closing with `}`, are plain text if no line is a JSON output object that sets a field. If one line is, the output is a parse failure.
- Any other output running from `{` to `}` that isn't valid JSON is a parse failure.

This output fails to parse, because its second line sets an output field:

```
{"step": 1}
{"continue": false}
```

**Fix.** Print the output object alone on stdout.